A marketing coordinator sees a budget warning from Claude in the main flow of her team's Slack channel, although she hasn't asked Claude for anything that day. She wonders why it wasn't kept inside the thread of the colleague who had.

This placement is how Claude Tag works. When usage passes 75% or 90% of a monthly spend limit, the cap on Claude Tag's usage, Claude posts a heads-up at the top level of the channel it was working in when usage crossed the threshold. Everyone in that channel sees it, not only the thread that triggered it. One place produces no such message: usage in a one-to-one DM with Claude doesn't post a heads-up.